**`pluginConfigs` example: the `deployer` plugin**

This `pluginConfigs` entry in a Claude Code `settings.json` stores one option, `api_endpoint`, for the `deployer` plugin from the `acme-tools` marketplace:

```json
{
  "pluginConfigs": {
    "deployer@acme-tools": {
      "options": {
        "api_endpoint": "https://api.example.com"
      }
    }
  }
}
```

The plugin ID `deployer@acme-tools` is the key, and the option name and its string value sit under `options`. Claude Code honors the entry in user or managed settings and ignores it in project and local settings.